Silence from a Claude Managed Agents webhook endpoint (beta) can be expected behavior. Nothing arrives for an environment's work items, for archiving an environment that is already archived, or for an environment update in which no field changed (`environment.updated` needs one or more). An agent update that creates no new version likewise sends no `agent.updated`. Deleting an archived environment is not on this list, since it emits `environment.deleted`.